A diagnostic prompt, which asks Claude Opus 5.5 to find a misunderstanding and teach from it, works well when it does three things. It pins down the exact step where understanding breaks. It says what a good explanation would let you do afterward. It attaches the data from which a workbook will be built. In Claude Academy's example, the user loses the thread on why a 99% accurate test doesn't mean a 99% chance of being sick, wants an explanation "I could redo with different numbers on my own," and attaches a hiring pipeline export.